# Test plan: async tool results on message threads

This plan exercises an application that uses async tools on Claude Messages API message threads. A running result reports that a call is still working, and a late result arrives for it afterward. The create request opens a thread, and continue requests extend it.

**Placement tests**

| Test | Expected behavior |
| --- | --- |
| A running result is ready | It is sent on a continue request like any other new message |
| A late result and user text are both pending | The late result is in the request's first message, ahead of all text |
| A late result is placed elsewhere in `messages` | Our builder rejects it, because the API can answer with a 404 error or the `unexpected tool_use_id` error |

**Cases where `thread_not_found` (404) is expected**

| Setup | Result types affected |
| --- | --- |
| The tool was defined by a `tool_addition` block (mid-conversation tool changes, beta) | Running and late |
| The thread starts at a `compaction` block | Late |
| The prior response left a server tool call, an MCP connector call, or a run of Claude's code unfinished | Running and late |
| The prior response ended the turn, and the thread's `tools` includes a server tool | Late |

For each row, assert that the application catches the error and keeps the result instead of discarding it.

**Routing test**

Start an async call, then let compaction at a token threshold produce a `compaction` block before the call ends. The application should send that conversation without `thread`, because a call still running at a `compaction` block calls for leaving the thread behind.